**xhigh and max effort levels in Claude Code**

xhigh and max are two of the effort levels that the `/effort` command offers in Claude Code. The xhigh level is meant for complex coding and agentic work: it reasons more deeply than high, yet avoids the full token cost of max. The max level is meant for hard debugging or architecture decisions, where Claude should reason for as long as it needs. Because max burns through usage limits faster, activate it per session.